`/rewind` in Claude Code reverts files that are tracked by checkpoints, the restore points for files Claude edits with its file editing tools. A file that was changed only by Bash commands is not tracked, so a rewind leaves it exactly as it is. To get the earlier contents of such a file back, use version control, such as Git. The case differs for a file Claude first edited with its editing tools: later Bash changes to that file are undone.